**Q: Which ways of setting a User-Agent does Claude Code's privacy mod recognise?**

The mod refuses a call that pairs the account's email address with a word that declares who is calling, and a User-Agent is one such word. Two lists define it.

`USER_AGENT_WORD` covers `User-Agent`, `user_agent`, `--user-agent`, `-UserAgent`, a prefix of those flags, and `UA=`.

`CLIENT_FLAGS` covers `curl -A`, `wget -U`, and `-User` for PowerShell's web commands and for Windows PowerShell's `curl` and `wget` aliases of them. PowerShell accepts other dashes as well, so the en dash, em dash and horizontal bar are matched too.